**Getting company, industry and market intelligence into AI tools**

Someone who wants standardized company financials, industry reports, expert insights or startup data available inside an AI app or tool can find a connector for that purpose in Claude's marketplace. Its job is to deliver business intelligence covering companies, industries and markets straight into those apps and tools. The connector is named Speeda, it supplies Speeda's own intelligence, and its page is claude.com/marketplace/plugins/speeda.